**Q: I have directions that only make sense for our weekly team meeting deck. I don't want them affecting everything else I do in Cowork. Where should they go?**

Put them in project instructions. In Claude Cowork, a project is a workspace for one stream of work, and its instructions behave like global instructions (the brief applied to every session) except that they are scoped to that single project. Create a project for the weekly meeting and describe what it's for, along these lines:

> This project is for our weekly transformation team meetings. The purpose is to gather data from across the organization and distill it into a slide deck each week.

Your global instructions can then stay focused on you and your general preferences.